**Capacity planning: 12,000 reports and the Claude token counting limits**

A team holds 12,000 PDF reports and wants an input token estimate for each one before asking Claude to process it. Counting first tells them which prompts fit the model's context window and helps them pace the real requests to stay within their usage tier's rate limits. Three planning questions follow.

*Cost of the counting pass.* There is none: the Claude API's token counting endpoint is free to use.

*Speed of the counting pass.* The endpoint has a requests-per-minute (RPM) limit set by usage tier. One count per report makes 12,000 requests.

| Usage tier | Token counting RPM | All 12,000 within one minute? |
| --- | --- | --- |
| Start | 5,000 | No |
| Build | 10,000 | No |
| Scale | 20,000 | Yes |

On Start or Build the team spreads the pass over more than a minute, or requests a higher limit.

*Effect on live traffic.* The team's production service creates messages at the same time. Token counting and message creation are limited separately and independently, so the 12,000 counts use none of the message creation limits, and production messages use none of the counting limit.

One input constraint shapes the job. The counting endpoint takes PDFs only as base64-encoded data, under the same PDF requirements as the Messages API. A `document` block with a `url` or `file` source returns an `invalid_request_error`, so each report has to be read and encoded before it is counted.